Copying the right identifier out of AWS KMS matters once a key has been labeled `anthropic-cmek`. The ARN to supply on Claude Platform on AWS is the one belonging to the key, because Anthropic turns away an ARN that points to an alias. Regionality is the second thing checked: a multi-Region key is refused too, so choose single-Region at creation. Both rules apply when the key is added for CMEK (customer-managed encryption keys) in the Claude Console.